A real-estate startup has 400 test listings for its Claude-powered description writer and needs a smaller set to iterate on. The developer's first idea is to keep every fifth listing. Looking at trial results, though, she sees that many listings pass every time and a few fail no matter what the prompt says.

The better cut keeps the discriminating cases. Cases that always pass or always fail tell nothing from round to round, so spending on them each iteration buys no information about a prompt change.

The selection uses the eval's pilot, the trial run. Cases are ranked by signal, using measures such as:

- cross-rep score variance, or how much a case's score moves across repeated runs;
- distance from the median;
- judge disagreement, where a model grades the outputs.

She sorts the pilot's listings on that ranking and keeps the top K, where K is the number of cases retained.